**Can an earlier crate version reach Claude 4.6 on Bedrock?**

No. For Claude 4.6 and the models before it on Amazon Bedrock, downgrading the Claude API Rust SDK is not an option, as there is no older Rust release to go back to. The fix is made on the call, through a header whose value depends on the client's module:

```rust
// clients from bedrock_mantle
.header("anthropic-version", "2023-06-01")

// otherwise on Amazon Bedrock
.header("anthropic-version", "bedrock-2023-05-31")
```

Both lines set the same header, `anthropic-version`.